**Q: I thought dynamic workflows were only usable from Claude Managed Agents. I'm building on the Claude Agent SDK and want to check a report's claims against its reference documents. Out of luck?**

You can trigger a dynamic workflow from the Claude Agent SDK, and there is a recipe for your use case. "Orchestrate subagents at scale with dynamic workflows," published in the Claude Cookbook in July 2026 by Preston Tuggle and Jimmy Chan, starts a dynamic workflow from the Agent SDK to fact-check a report against source documents. The checking is spread across subagents, which are helper agents that take on parts of the job, and they run in parallel. The recipe uses two kinds of subagent: verifiers and skeptics.